**Connecting to an MCP server without standard input/output**

A developer who doesn't want an MCP client and an MCP server to communicate through standard input/output has other options. The Model Context Protocol (MCP) is transport agnostic, which means the client and the tool-providing server can use different communication methods, so standard input/output is only the most common one. The connection can instead be made over a network protocol: HTTP, WebSockets or various others.